New hires at a landscaping company keep asking IT which tools aren't worth requesting in Claude Enterprise. A developer wants the welcome email to include the current list automatically.

That list is the organization's connector request blocks: connectors it has blocked from member requests. The Admin API's Connectors API reads them:

```http
GET /v1/organizations/connector_request_blocks
anthropic-beta: ce-connectors-2026-09-16
```

To read a single block, use `GET /v1/organizations/connector_request_blocks/{directory_connector_id}`. Mind the identifier. On block and request paths, the placeholder takes the `directory_connector.id` of the block or request. A connector's own `id` fills `{connector_id}` on `/connectors` paths instead.

A Compliance Access Key with `read:compliance_org_data` can make these calls while the Compliance API is on. The Connectors API is in beta for Claude Enterprise organizations, excludes those with HIPAA readiness enabled, and returns 404 Not Found without the beta header.